The task panel below the input box in Claude Code shows a one-line progress summary while a dynamic workflow, a background script orchestrating many subagents, is running. Pressing the down arrow focuses the summary, and pressing Enter then expands it. The `/workflows` command is the other way to watch a run. Dynamic workflows are on all paid plans, with Pro turning them on in `/config`, and also work with Anthropic API access, Amazon Bedrock, Google Cloud's Agent Platform and Microsoft Foundry.